Rather than setting up Workload Identity Federation by other means, an organization admin can have the Anthropic Terraform provider create all three pieces a pipeline needs on the Claude API: the service account, the issuer, and the rule. It takes one apply at a terminal, preceded by `ant auth login --profile admin --scope org:admin`. Remember that this sign-in leaves `admin` as the active profile; `ant profile activate default` undoes that.